The Zoom plugin's granular OAuth scopes reference (granular-scopes.md, in Anthropic's knowledge-work-plugins repository) shows only a `:master` scope for these Zoom account endpoints:

| Endpoint | Scope |
|---|---|
| Get an account's webinar registration settings | `account:read:registration_settings:master` |
| Update an account's webinar registration settings | `account:update:registration_settings:master` |
| Get account's managed domains | `account:read:managed_domains:master` |
| Get account's trusted domains | `account:read:trusted_domains:master` |
| Update options | `account:update:options:master` |